A page of resource descriptions, a cursor for the next page, and caching values of `"ttlMs": 300000` and `"cacheScope": "public"` arrive together in this Model Context Protocol (MCP) `result` object from version 2026-07-28:

```json
{
  "resultType": "complete",
  "resources": [
    {
      "uri": "file:///project/src/main.rs",
      "name": "main.rs",
      "title": "Rust Software Application Main File",
      "description": "Primary application entry point",
      "mimeType": "text/x-rust",
      "icons": [
        {"src": "https://example.com/rust-file-icon.png", "mimeType": "image/png", "sizes": ["48x48"]}
      ]
    }
  ],
  "nextCursor": "next-page-cursor",
  "ttlMs": 300000,
  "cacheScope": "public"
}
```

The entry describes a Rust file and gives it a 48x48 PNG icon. These values are illustrative, and the object is the sample answer to a `resources/list` request.